**Which Claude models can I pick for an agent that connects to MCP servers?**

The MCP (Model Context Protocol) connector in Claude Managed Agents, a beta feature, supports these model IDs:

- Fable: `claude-fable-5-2`, `claude-fable-5-1`, `claude-fable-5`
- Mythos: `claude-mythos-5-2`, `claude-mythos-5-1`, `claude-mythos-5`, `claude-mythos-preview`
- Opus: `claude-opus-5-6`, `claude-opus-5-5`, `claude-opus-5`, `claude-opus-4-8`, `claude-opus-4-7`, `claude-opus-4-6`, `claude-opus-4-5-20251101`
- Sonnet: `claude-sonnet-5-6`, `claude-sonnet-5-5`, `claude-sonnet-5`, `claude-sonnet-4-6`
- Haiku: `claude-haiku-5-5`, `claude-haiku-4-5-20251001`

That is 20 models. Two of the IDs carry a date suffix, `claude-opus-4-5-20251101` and `claude-haiku-4-5-20251001`, so copy those exactly. The chosen ID goes in `model` when you create the agent, for example `model="claude-opus-5-6"` in Python.